When an auction closes, a collectibles marketplace's assistant on `claude-mythos-5-1` must lose its bidding function and also be told what to say to late bidders. The developer expects to need two separate messages.

One is enough. With mid-conversation tool changes (beta, enabled on the Claude API by the `inline-tools-2026-09-15` header), the `content` array of a `role: "system"` message can hold `tool_addition` or `tool_removal` blocks alone or together with `text` blocks:

```json
{"role": "system", "content": [
  {"type": "tool_removal", "tool": {"type": "tool_reference", "name": "place_bid"}},
  {"type": "text", "text": "The auction has ended. Suggest similar open listings."}
]}
```

Here `place_bid` is a tool declared in the request's `tools` array. The change applies from that position in the conversation onward. Two limits hold: the message must meet the usual placement rules for mid-conversation system messages, and it can't directly follow a paused turn.